**The `=?base64?` prefix and `?=` suffix in MCP headers**

The prefix `=?base64?` and the suffix `?=` indicate that a header value is Base64-encoded in the Model Context Protocol (MCP) Streamable HTTP transport, protocol version 2026-07-28. Both markers are case-sensitive and MUST appear exactly in this lowercase form. Servers and intermediaries that need to inspect a marked value MUST decode it. During validation in particular, a server MUST decode an encoded `Mcp-Name` or `Mcp-Param-{Name}` value before comparing it to the corresponding value in the request body.